Priyanka maintains a payments service and asked Claude Code to check her staging logs every hour. The first check didn't happen on the hour, and she wondered whether the schedule was broken.

What she saw is jitter, a deliberate offset that Claude Code applies to session-scoped scheduled tasks, the prompts that re-run inside a session. It exists so that many sessions don't call the API at the same moment. A recurring task can start late, and a one-shot task can start early.

To find the real due time, she reads the terminal row under Claude's `CronCreate` call, where the time follows the schedule, for example `next run 10:21 AM`. Later she can ask "what scheduled tasks do I have?" and look for `next run` in the rows under the `CronList` call. These next run times require Claude Code v2.1.299 or later.